**Q: One of my MCP servers is open to anyone and the other wants OAuth. How do their definitions differ in a Claude request?**

They differ by one field. The MCP connector (beta) in the Claude Messages API supports OAuth Bearer tokens for Model Context Protocol (MCP) servers that require authentication. For the protected server, pass the token as `authorization_token` in its `mcp_servers` definition:

```json
{
  "type": "url",
  "url": "https://example-server.modelcontextprotocol.io/sse",
  "name": "example-mcp",
  "authorization_token": "YOUR_TOKEN"
}
```

For the open server, omit `authorization_token` and keep the required `type`, `url` and `name`. The field is optional, and it's needed only when that particular server requires a token.